Wherever an Electron app's renderer process and main process communicate, there is an inter-process communication (IPC) boundary, and a Zoom Meeting SDK integration should validate every one of them. The same integration wires preload and main process APIs to invoke the SDK. This validation requirement is one of three rules listed under "Security baseline" in the Meeting SDK Electron Setup Guide of the partner-built Zoom plugin, found in Anthropic's knowledge-work-plugins repository on GitHub.